Claude Haiku 3 (`claude-3-haiku-20240307`) is a retired model, and so is Claude Haiku 3.5 (`claude-3-5-haiku-20241022`, with the alias `claude-3-5-haiku-latest`). The retirement applies on three platforms: the Claude API, Amazon Bedrock, and Claude Models on Google Cloud (Google managed). Messages API code written for either model has a migration path to Claude Haiku 5.5, whose model ID on the Claude API is `claude-haiku-5-5`.